# Test Plan: A Helper That Reconfigures Managed Agents Sessions

This plan covers an internal helper that updates the tools of a Claude Managed Agents session (beta). The reference implementation uses the Python SDK, and its core call is:

```python
client.beta.sessions.update(
    session.id,
    agent={
        "tools": [
            {"type": "agent_toolset_20260401"},
            {"type": "mcp_toolset", "mcp_server_name": "linear"},
        ],
        "mcp_servers": [
            {"type": "url", "name": "linear", "url": "https://mcp.linear.app/sse"}
        ],
    },
)
```

**Case 1: clean update.** On an `idle` session with no open workflow run, expect the agent toolset, the Linear toolset and the Linear MCP server afterward.

**Case 2: replacement.** Begin with a session that has an extra MCP server and make the same call. Expect the extra server to be gone, because arrays are replaced and never merged. The helper's "add" mode must `GET` the session, modify the array and `POST` it back.

**Case 3: paused run.** Leave a workflow run open and paused on an `idle` session. Expect a 400 error, the same as for a running one. Retry after a `user.message` has asked the agent to stop its runs, or after all runs end.

**Case 4: scope.** Change a permission policy and the `blocked_domains` filter. Expect both to hold for the remainder of the session, and expect the underlying agent to show no change.

**Case 5: naming in ports.** Check for `mcpServers`, `allowedDomains` and `blockedDomains` in Java and PHP, `McpServers` in C#, and `MCPServers` in Go. C# and Go share `AllowedDomains`, `BlockedDomains`, `Tools`, `Model`, `System` and `Skills`. Ruby spells `system` as `system_`.